**If Common Room has barely anything on a new prospect, does the weekly brief fill the empty sections with reasonable guesses so it looks complete?**

No, the instructions rule that out. When Common Room returns little for a meeting's account or attendees, the plugin's `weekly-prep-brief` skill tells Claude to mark that meeting "Limited Data". Claude is then to show only what Common Room returned plus any web findings, and to state what is missing so the rep can check before the call. The skill is explicit on this point: "Don't fill the template; every fact must come from a tool call."